Provisional mode is a way of running the use-case-triage skill in Anthropic's ai-governance-legal plugin (claude-for-legal repository), started when the user says "provisional". Triage runs normally but on generic defaults: middle risk appetite, lawyer role, US jurisdiction and no registry. Claude therefore classifies by general AI governance principles rather than matching a registered entry. The reviewer note and every finding block carry the tag `[PROVISIONAL]`, and the output ends by recommending `/ai-governance-legal:cold-start-interview` for results calibrated to the user's registry, jurisdiction and risk appetite.